Prefixes distinguish the identifiers in the sample `Workspace` object that Anthropic shows for the Claude API's Get Workspace endpoint. A value beginning with `wrkspc_`, such as `wrkspc_01AbCdEfGhJkLmNpQrStUvWx`, is the Workspace `id`. One beginning with `ekey_` belongs to `external_key_id`, and one beginning with `uprof_` belongs to `user_profile_id`. The hyphenated UUID-style value `f8a7b6c5-4d3e-4f1a-8b9c-0d1e2f3a4b5c` sits in `compartment_id`. The plain string `"workspace"` is found in the `type` field.